The support chat of an online furniture shop runs on Ruby and has always shown Claude's answers all at once. To make replies appear gradually, a developer adds `stream: true` to the existing `client.messages.create` call. The next request fails with an `ArgumentError`.

That error is expected in the Claude API Ruby SDK. Calling `client.messages.create(..., stream: true)` raises `ArgumentError`. Streaming, which means receiving the response in pieces while it is generated, goes through a separate method, `client.messages.stream`. The fix is to switch methods and remove the `stream: true` argument:

```ruby
stream = client.messages.stream(
  model: :"claude-opus-5-6",
  max_tokens: 64000,
  messages: [{ role: "user", content: "How do I care for an oak table?" }]
)

stream.text.each { |text| print(text) }
```

The `model`, `max_tokens` and `messages` arguments are passed in the normal way, and the returned stream's `text` helper supplies the reply in pieces.